**Q: OK, so prefix_diff.py says my Claude API requests don't match, great. But my prompts are huge. Do I really have to eyeball two JSON bodies to see what moved?**

No. `prefix_diff.py`, which looks for history edits that invalidate thinking blocks on preserved-thinking models such as Claude Fable 5.1, follows each mismatch with an attribution line. It names the place that changed and the first differing character:

```text
system[0] changed at char 53: "... Be concise." -> "... Be concise. Current time: 2026-09-02T15:04:05Z."
tools: lookup_order description changed at char 23: "...order by id." -> "...order by id. Today is 2026-09-02."
messages[2] (user) content[1] (text) removed: {"text":"<reminder>Answer in one sentenc...
messages[1..2] removed (assistant, user)
```

These show a timestamp added to the system prompt, a date appended to a tool description, a stripped reminder block, and two dropped messages.